**`inference.provider: gateway` and the Claude API variables**

`gateway` makes a self-hosted Claude Managed Agents server call a model gateway that you run, authenticating with a key or token that the gateway accepts. Like `bedrock`, `vertex`, and `foundry`, this value removes the need for a Claude API key, and the server ignores `ANTHROPIC_API_KEY`, `ANTHROPIC_AUTH_TOKEN`, and `ANTHROPIC_BASE_URL`. A gateway brings the single exception to that rule: you can tell the server to read the gateway's key from one of those variables.